"Every turn as a branching point" is how Anthropic's guide "Using Claude Code: session management and 1M context" (April 15, 2026) frames the moment after Claude finishes a request. It lists five options. Continue sends another message in the same session. `/rewind` (Esc Esc) jumps back to a previous message to try again. `/clear` starts a new session, usually with a brief distilled from what was just learned. Compact summarizes the session and keeps going on top of the summary. Subagents take the next chunk of work in their own clean context. Continuing is the most natural course; the other four exist to help manage context.